A solutions architect, Tomás, has two clients who both want recordings in Amazon S3. One records ordinary Zoom Meetings; the other runs sessions in a custom app built on the Zoom Video SDK. He wonders whether one design can serve both.

According to the Bring Your Own Storage (BYOS) guide in the Zoom plugin for Claude, it cannot, because BYOS works for Video SDK only. For the Video SDK client, Zoom writes directly to S3 during recording. That client needs just an S3 bucket and credentials, and has no bandwidth cost.

The Meetings client needs the Recording Download Pipeline instead. It runs after the recording completes: the customer downloads the recording from Zoom and uploads it to S3. That approach requires a webhook server plus download code, and the customer pays for the download.